Because the Claude API's text editor tool (`str_replace_based_edit_tool`) works on your local filesystem, a requested read, creation or modification can be blocked for lack of access. What should the application send back? It returns an appropriate message as the result of that tool call and sets `is_error` to `true`. This case is known as a permission error, and a blocked write can be reported as follows:

```json
{
  "role": "user",
  "content": [
    {
      "type": "tool_result",
      "tool_use_id": "toolu_01A09q90qw90lq917835lq9",
      "content": "Error: Permission denied. Cannot write to file.",
      "is_error": true
    }
  ]
}
```